**I'm new to Anthropic's Compliance API. What is `BetaComplianceReviewItemDetails` for, and how many kinds do I need to handle?**

A review item is what the beta Compliance API returns from `GET /v1/compliance/review/items/{item_id}`: a message that Anthropic flagged for your organization to review. `BetaComplianceReviewItemDetails` is the type that holds whatever is particular to one kind of review item. It lists a single variant, defined like this:

```
BetaComplianceReviewItemDetails = BetaComplianceReviewMessageDetails
```

So `BetaComplianceReviewMessageDetails` is the one kind of details the API reference gives for this type, and no other variant appears next to it.